The head of a retailer's transformation office has a promising proposal: an agent that handles supplier disputes. The work needs judgment and the business value is clear, but nobody has confirmed system credentials, and the experts have no review time set aside. He wonders whether to staff it anyway.

Anthropic's forward deployed engineering (FDE) playbook, published December 7, 2026 as "How Anthropic's engineers turn ideas into AI agents," puts every use case through two prioritization checkpoints. The first asks whether it is agent-shaped, technically and commercially. The second asks whether it is ready to build.

A use case that passes the first but not the second goes to the route called Delay, with a short list of what needs to change. Use cases that pass both checkpoints get a dedicated team and move on to Phase 2: Discover and design.